An event coordinator keeps about forty tabs open at all times. She gives Claude one long instruction to research venues, compare caterers, and draft a schedule in her browser, and the whole thing crawls.

Performance issues in Claude in Chrome, the browser extension on paid Claude plans, have two suggested remedies. One is to close tabs that aren't needed, which frees up browser resources. The other is to consider breaking a complex task into smaller steps. For the coordinator, that means shutting the tabs left over from past events and then splitting her request: she asks for the venue research first, follows with the caterer comparison, and requests the schedule last.